One large pull request is about to fix every history rewrite in a math tutoring app running on Claude Haiku 5.5. The reviewer objects that if things improve, nobody could say which change helped.

The app is subject to preserved thinking, the Claude API check that invalidates `thinking` blocks once anything earlier in the conversation is edited. The migration workflow fixes causes one at a time, and its report lists one diff per cause, numbered in application order. Each diff carries one of three tags:

- *applied and measured*: the change was made and its effect measured
- *proposed*: listed with its expected effect
- *needs an eval*: a behavior-affecting change that has no eval yet, safety fixes aside

The report also gives the break share, meaning the share of conversations with a break, before and after. The developer splits the pull request along those lines.